**Q: What does `platform_workspace_user_profile_attached` mean? It turned up in our Compliance API results.**

That activity says a user profile was attached to a workspace on Claude Platform. The attachment has a practical effect: inference requests that the workspace serves have to name that profile. So the entry marks a new requirement on requests, which makes it useful when you want to know when that rule started applying to a workspace. To list only these events, filter `GET /v1/compliance/activities` by type:

```
GET /v1/compliance/activities?activity_types[]=platform_workspace_user_profile_attached
```